How much of an attached document does an AI security server see when it judges a prompt? It can get the attachment's metadata and text extracted from it, and the transcript might contain just the portions that Claude reads as text. The underlying bytes of the file, or of any image, aren't included. These limits apply to prompt frames, the requests used for prompt checks in Inference hooks, the Claude Enterprise feature for allowing or denying governed requests before inference.